**Saved OAuth metadata for MCP tunnels (Claude Enterprise)**

Claude keeps a saved copy of the OAuth metadata that it reads for a connector served through an MCP tunnel in Claude Enterprise. You can't clear this copy, so an edit to the metadata takes effect only when Claude reads it again during a sign-in. The copy has no influence on the issuer and endpoints that are set in a Tunnel OAuth configuration.